**New to memory stores: how should I write the folder filter when listing memories?**

*I want everything under a `projects` path, and I'd guessed `path_prefix=proj` would be close enough.*

It won't be under the `agent-memory-2026-07-22` beta header, which Claude Managed Agents added on July 2, 2026. With that header, `path_prefix` on the list call had to end with `/`, and it matched whole path segments where it used to match a substring. Write out the full segment name with the trailing slash, as in `projects/`, on this endpoint:

```
GET /v1/memory_stores/{memory_store_id}/memories
anthropic-beta: agent-memory-2026-07-22
```

Watch `depth` as well. The header limited it to `0`, `1`, or leaving it out, and any other value, such as `2`, returned a `400` error.